`anthropic_beta_environments` is a data source in the Anthropic Terraform provider, which is in public beta and manages an Anthropic organization and Claude Managed Agents resources as code. The data source returns environments in `items`, a read-only list attribute. A configuration installs the provider from the Terraform Registry with `terraform init` when it uses the official address:

```hcl
source = "anthropics/anthropic"
```